**Who issues a replacement setup token for an MCP tunnel**

An operator who needs a fresh setup token for an MCP tunnel in Claude Enterprise asks someone with the Owner or Primary Owner role. That person opens **Organization settings > Tunnels** in claude.ai, goes to the tunnel in question, and creates the token under **Setup tokens**. A repeat of the same setup failure with the new token is a case for the Anthropic account team. Tunnels in research preview must be on release 3.0.0 or later for these instructions to apply.